The Insight Timer listing in the Claude marketplace gives three example needs a user might bring: winding down before bed, calming nerves ahead of a meeting, and finding a Yoga Nidra session for tonight. For requests like these, the listing says, "Just ask and Claude will surface the right tracks, teachers, or talks." The examples illustrate the kinds of questions the integration is meant to answer.